**Q: Any way to preview how a chart looks to someone who's colorblind before I send it out? What does Anthropic's data plugin suggest?**

Run it through a colorblind simulator. Anthropic's knowledge-work-plugins repository on GitHub includes a data-visualization skill, part of the Data Analyst plugin, and its guidance on color blindness recommends testing charts with this kind of tool. The two examples it names are Coblis and Sim Daltonism.

That test is one of four color blindness recommendations in the skill. The other three are to never rely on color alone to distinguish data series, to add pattern fills, line styles or direct labels, and to use seaborn's colorblind-friendly palette, `sns.color_palette("colorblind")`.